Eight tools appear in the Claude marketplace entry for Vercel's AI app builder. Four have "chat" in their names: `createChat`, `getChat`, `listChats` and `sendChatMessage`. The other four are `listMessages`, `getPreview`, `resolveTask` and `import-claude-design-from-url`. Together they make up the listed tool set of v0 MCP, which is the official MCP server from Vercel for v0.